**Briefing: the Fullstory plugin for Claude**

Fullstory has a plugin in the Claude plugin marketplace, with a listing at https://claude.com/marketplace/plugins/fullstory. The listing states the plugin's purpose in a single sentence: "Connect Claude to Fullstory to query behavioral analytics, session replays, and customer experience insights."

Two ideas sit in that description. The first is the connection: the plugin links Claude with Fullstory. The second is what the connection is for, which the listing describes as querying. Once connected, Claude can ask Fullstory for information.

The listing names three kinds of material that Claude can query through the plugin:

- Behavioral analytics, meaning analysis of how users behave.
- Session replays, meaning playbacks of user sessions.
- Customer experience insights, meaning findings about what customers experience.

Apart from the description, the marketplace entry for Fullstory offers an install option and a "View source" link for the plugin's source. It also displays an install count, which stood at 266 when the listing was recorded.